Refusals under Linked billing, the Claude API beta feature for customer-paid usage, usually trace back to one of these causes:

- **A limit was hit.** The customer reached the spend cap that they set for the developer's app, or their organization reached its monthly spend limit.
- **Credit is lacking.** No credit on the customer's account can pay for the request.
- **The link is gone.** The connection between the customer's Claude organization and their user profile, the developer's record for them, has ended.